**`cited_text`**

`cited_text` is the string field of a `search_result_location` citation, the citation type that the Claude Messages API returns for `search_result` blocks you supply. It contains the full text of the cited block or blocks, concatenated. Its value equals the contents of this slice of the search result's `content` array, joined together:

```
content[start_block_index:end_block_index]
```

The start index is 0-based and the end index is exclusive. With a start of 1 and an end of 3, `cited_text` is the text of the second and third blocks combined.